A Claude Managed Agents session can be viewed in a browser, using the Console's session viewer hosted on the developer's own machine. The `ant` CLI starts a server on `127.0.0.1` for this, shows its URL, and keeps it up until Ctrl+C is pressed. A browser launches automatically; anyone who only wants the printed address adds `--no-browser`. The flag that turns the mode on is `--web`:

```sh
ant beta:sessions connect sesn_011CZkZAtmR3yMPDzynEDxu7 --web --no-browser
```